**Building a whole test pipeline for one Claude prompt feels like overkill. Couldn't we just fix things when users report them?**

Waiting for reports means your users are the ones who find the problems. The goal of a prompt evaluation pipeline, which scores a prompt through automated testing, is to catch problems during development, before users encounter them.

Your sense of the cost is accurate: a pipeline requires more upfront investment in time and testing infrastructure than trying a prompt a few times by hand. That investment pays off in the reliability and robustness of the final application, which matters because users will interact with a deployed prompt in ways you never anticipated.